Checkpoints of the Access Transparency transparency log (beta) are signed statements that commit to every entry so far, and each one carries the tree size. The Compliance API never serves historical ones, so storing each checkpoint you are served is up to your verifier. A stored checkpoint is used later like this: send its tree size as `from` to `GET /v1/compliance/transparency_log/consistency?from={size}`, and the response holds the proof that the latest published checkpoint extends it.